`MobileRTC.shared().getMeetingService()?.getInMeetingAICompanionController()` is the Swift expression that obtains the AI Companion controller in the iOS example of the partner-built Zoom plugin (anthropics/knowledge-work-plugins). AI Companion is Zoom's set of AI meeting features, and the controller serves meetings embedded with the Zoom Meeting SDK. Calling `isAICompanionEnabled()` on it reports whether AI Companion is on, and the example unwraps that optional result with `if let` before printing it.

```swift
let aiController = MobileRTC.shared().getMeetingService()?.getInMeetingAICompanionController()

if let isEnabled = aiController?.isAICompanionEnabled() {
    print("AI Companion enabled: \(isEnabled)")
}
```